An application that tracks the progress of a workflow run in Claude Managed Agents (beta) can't rely on webhooks, because run events have none. It also doesn't see the workflow that the agent wrote or the agent's calls for starting and managing runs. Two routes remain: read the primary thread's stream, or list the session's events. Either one delivers the `workflow_run.*` events, among them `workflow_run.status_running`, `workflow_run.status_idle` and `workflow_run.phase_started`.